The DCF Model Troubleshooting Guide, shipped with the dcf-model skill in anthropics/financial-services, addresses a discounted cash flow model whose implied share price is far too low. It says to verify that net debt versus net cash is correct and to check whether WACC (weighted average cost of capital) is too high. It also says to review whether the projections are too conservative and to consider whether terminal growth is too low.